# Worked example: three datetime tools and a Claude agent

An agent is an arrangement in which Claude receives a goal and some tools, then decides for itself which tools to call and in what order. The Claude Academy course Building with the Claude API illustrates this with three small tools:

- `get_current_datetime` returns the current date and time.
- `add_duration_to_datetime` adds time to a given date.
- `set_reminder` creates a reminder for a specific time.

None of them does much alone. The interest lies in how Claude chains them.

**Request 1: "What's the time?"** One call is enough.

```text
get_current_datetime
```

**Request 2: "What day of the week is it in 11 days?"** Claude needs a starting date first, and then it adds the 11 days.

```text
get_current_datetime -> add_duration_to_datetime
```

**Request 3: a gym reminder for next Wednesday.** Here Claude might use all three tools in sequence.

```text
get_current_datetime -> add_duration_to_datetime -> set_reminder
```

**Request 4: "When does my 90-day warranty expire?"** The 90 days run from the date of purchase, and the user has not given it. Claude recognizes that information is missing and asks when the item was bought. The expiration date is calculated after the user answers.

No one wrote a separate procedure for any of these four requests. The same three tools cover all of them because Claude chooses the combination each time. The real power of an agent comes from this ability to join simple tools in unexpected ways and handle surprisingly complex requests.